The `text_editor_20250728` version of the Claude API text editor tool has two properties to know during a migration from Claude Haiku 3.5 or Claude Haiku 3 to Claude Haiku 5.5, for which it is the version to adopt:

```text
version:    text_editor_20250728
tool name:  str_replace_based_edit_tool
```

The first property is that tool name. The second is an omission: this version includes no `undo_edit` command. Applications that don't use the text editor tool have nothing to change for this step.